# Pre-launch checklist for a Compliance API Activity Feed importer

This list covers an importer that copies activities from `GET /v1/compliance/activities` into a database and adds readable labels. Its paging logic should match this backfill loop, where the cursor is the opaque `last_id` string from a previous page:

```text
cursor = stored_cursor
loop:
  if cursor is not null:
    page = GET /v1/compliance/activities?after_id={cursor}&limit=100
  else:
    page = GET /v1/compliance/activities?limit=100
  store(page.data)
  if page.last_id is not null:
    cursor = page.last_id
  if not page.has_more: break
persist(cursor)
```

**Paging**
- The first run, which has no stored cursor, omits `after_id`.
- A null `last_id` never overwrites the cursor.
- The loop exits when `has_more` is false.
- The cursor is saved after the loop, once all pages are in storage.

**Labels**
- No column depends on `filename` or `title`. On file, project document, and artifact activities, those fields are always `null`, an empty string, or absent as of September 24, 2026, older records included.
- Names are fetched from the matching metadata endpoint by `claude_file_*`, `claude_proj_doc_*`, or `claude_artifact_version_*` ID.
- The lookup uses a Compliance Access Key that holds `read:compliance_user_data`.
- Rows still import when no name is obtainable, which is the case after the item is deleted or when the activity lacks such an ID.

**Cloud sessions**
- Older time windows are queried again and deduplicated on `id`, because `ccr_session_deleted` is dated at the deletion but can arrive hours or days after the Compliance API or the retention policy deletes the session's chat.
- No step waits for that activity indefinitely. A session deleted because a user deleted a scheduled task never gets one.